**Which parameter manages context for a tool-using agent?**

An agent that calls tools again and again on a complex task builds up a very large conversation. Developers who want the Anthropic Python SDK (0.74.1 or later) to manage that growth automatically, by summarizing the history once a token threshold is passed, use the `compaction_control` parameter. This is the SDK-based form of automatic context compaction shown in the Claude Cookbook's recipe of November 24, 2025. It differs from server-side compaction, which the same recipe recommends for Opus 4.6.